A consultant built a small add-on for Claude Desktop and wants five clients to have it without publishing it to everyone. He also plans frequent fixes and wonders how clients will receive them.

His add-on is a custom desktop extension, a local MCP (Model Context Protocol) server packaged as a .mcpb file. He can distribute it privately by sharing that file directly with specific users or teams. For broader reach, he can submit it to the official directory. The choice affects updates. Extensions from the official directory update automatically by default. A privately distributed extension does not, so each time he releases a fix, his clients must install the updated .mcpb file manually.